Before approving an AI-drafted industry report process for her team, a head of equity research wants to know in what order the work gets done. The `sector-overview` skill in the market-researcher plugin of Anthropic's anthropics/financial-services repository lays out a six-step workflow:

1. Define scope
2. Market overview
3. Competitive landscape
4. Valuation context
5. Investment implications
6. Output

The sequence starts by fixing what the report covers and for whom. It then sizes the market and describes its structure and trends, profiles the leading companies, and reviews trading and transaction multiples. The fifth step draws out opportunities, debates and catalysts, and the sixth packages everything as a Word document or PowerPoint with an Excel appendix. She can use the same six steps as her review checklist when a draft comes back.